**`hybrid_search_similar_frauds` custom tool**

`hybrid_search_similar_frauds` finds precedent for the Claude Cookbook fraud review agent on Claude Managed Agents with MongoDB Atlas. It requires `transaction_id` and accepts an optional integer `k`, the number of precedents, which defaults to 5. The Python handler loads the transaction, uses its stored embedding and text as the query, and runs a `$rankFusion` pipeline (MongoDB 8.0 or later) that fuses vector and full-text rankings. The status filter defaults to `DECIDED_STATUSES`, so only already-decided cases qualify. The reviewed transaction is then removed:

```python
candidates = [c for c in candidates if str(c.get("transaction_id")) != str(transaction_id)]
```